What Claude asked a tool to do survives default tool result clearing; what the tool returned does not. If Claude ran a search early in a long session, the call and its query remain visible after the `clear_tool_uses_20250919` strategy removes the search result. Whether call parameters are cleared along with results is a separate choice in this Claude API beta feature, and the option that governs it is `clear_tool_inputs`, which defaults to `false`.